**Changing tools or the system prompt partway through a conversation**

Suppose a migration fix renames a tool, and your code applies it to conversations already in progress that return thinking blocks. Claude Opus 5.5 might accept such a Messages API request, but Claude Opus 5.6 rejects it by default, because everything ahead of a returned thinking block (system prompt, tools, messages) must match what was there before. Pruning an empty thinking block can have the same effect, as can an MCP server updating its tools. The result is the "bound to a different conversation" 400 error. Roll such fixes out on fresh conversations, and review your code for edits to earlier turns before switching.